Suppose you have just saved a new agent file in a Claude Code plugin and want to confirm the file is valid and then use it. The check happens in the shell: from the plugin directory, run `claude plugin validate .`, which inspects the component's file ahead of loading. Loading is a separate step with two options. You can begin a fresh Claude Code session, or you can stay in the session that is already running and enter `/reload-plugins`.